**Do I have to pick one of compaction, tool-result clearing and memory for my Claude API agent? I've been treating them as alternatives.**

They compose rather than compete, so you can layer them. Each one addresses a different slice of the context problem:

- **Tool-result clearing** drops old tool results from the current context window.
- **Compaction** summarizes the whole conversation in the current context window.
- **Memory** moves information out of the window into external storage, so it survives across sessions.

Clearing and compaction manage what is inside the window, and memory handles what must outlast it. You don't automatically need all three, either. The choice depends on which parts of the problem your workload actually hits: tool-result bloat, general in-session growth or cross-session persistence. When layering clearing with memory, set `exclude_tools: ["memory"]` on the clearing edit.